Ousterhout's law is the source of the warning against "voodoo constants", meaning configuration values that have no stated rationale. It applies to scripts in an Agent Skill on Claude Platform: an author who does not know the right value cannot expect Claude to have a clear way of determining it. `TIMEOUT = 47` and `RETRIES = 5` are such values. Documented Python constants give their reasons:

```python
# HTTP requests typically complete within 30 seconds
# Longer timeout accounts for slow connections
REQUEST_TIMEOUT = 30

# Three retries balances reliability versus speed
# Most intermittent failures resolve by the second retry
MAX_RETRIES = 3
```